**Decision guide: where should a reusable prompt live in Claude?**

Suppose you have a long prompt, such as a funding search, that you run again and again. There are three places to keep it, and they differ in effort and in reach.

| Option | What happens |
|---|---|
| Keep the text and paste it | You have to find the prompt and paste it every time. |
| Add it to your instructions in Settings | It is added to every chat, whether or not that chat needs it. |
| Turn it into a skill | Claude reads the full instructions only when a job calls for them. |

A skill is a folder containing a set of written instructions that Claude can follow. It fits the funding search because the instructions matter for one kind of job and are irrelevant to your other chats. Pasting costs you repeated effort, and Settings spreads the text into conversations that have nothing to do with funding. The skill avoids both problems.

Choosing a skill does not mean writing the file yourself. You can ask for one in a chat, with a request that begins "I want you to make a skill where every time I ask you to…" and then states the job and how it should be done. Claude may save the skill immediately. When Claude can't save skills for you, ask it for a step-by-step guide.

Before settling on the result, read it. Every line of a skill is something you could have typed, so you can question it and cut whatever a colleague doing the job wouldn't need.